`% of Sales` is a field in the QuickBooks sales-by-product report, and it measures share of the rows returned rather than share of the company. Trap 5 of the QuickBooks report traps file in Anthropic's Small Business plugin shows the effect on an example ledger. The report returned one product, Wholesale Coffee, at USD 36,587.65, and the field read `100.0%`. The profit-and-loss report (P&L) for the same quarter showed USD 971,794.04 of income, so the product report covered 3.8% of it, and nothing in the payload said so.